Bike shops get their product descriptions from a catalog tool that calls Claude on Amazon Bedrock. The release lead wants to switch every shop to Claude Opus 5.6 on Friday and asks whether changing the model is the whole job.

One AWS step comes first. None of the shops use Enterprise Frontier Safeguards (EFS), the option that keeps retained prompts and responses in customer-controlled storage. To serve Claude Opus 5.6 or Claude Fable models to end customers without EFS, a platform has to set its AWS account's retention mode beforehand:

```bash
aws bedrock put-account-data-retention --mode aws_review --region us-east-1
```

The setting is needed in every Region that the tool uses, so this line covers `us-east-1` and any other Region gets its own run. If the shops' requests are retained, Amazon stores and reviews them.